**Four misconceptions about Claude Managed Agents in Java, corrected**

Claude Managed Agents is a beta feature that the Anthropic Java SDK exposes under `client.beta()`. An *agent* is a stored configuration, and a *session* is a run that uses one.

**"I can open a session first and describe the agent later."** A session needs an agent that already exists. The flow always starts with `client.beta().agents().create()`, and the session then names that agent, either as `.agent(agent.id())` or through the typed builder `BetaManagedAgentsAgentParams.builder()...build()`.

**"Every incoming request should get a fresh agent."** Agents are persistent, so `agents().create` does not belong in the request path. Make the call once during setup, keep the ID that comes back, and hand the same ID to each later `client.beta().sessions().create` call.

**"If one run needs a different system prompt, I have to create another agent."** A session can supply its `agent` in the `agent_with_overrides` form to swap the model, the system prompt or the tools. The change holds for that one session and no other.

**"The client needs my API key written into the code."** The default constructor path reads credentials from the surroundings:

```java
import com.anthropic.client.okhttp.AnthropicOkHttpClient;

var client = AnthropicOkHttpClient.fromEnv();
```

`fromEnv()` resolves the `ANTHROPIC_API_KEY` variable, the `ANTHROPIC_AUTH_TOKEN` variable, or a profile made with `ant auth login` in the Anthropic `ant` CLI. It is the preferred choice for local development, and a key should not be hardcoded.